**A first Python request for a code-scaffolding bot**

For an internal chat bot that scaffolds backend code, a Python developer wants a Sonnet model to write the code and an Opus model to steer the design. The Claude advisor tool does this: a faster executor consults a higher-intelligence advisor during generation. Since the tool is in beta, the Python SDK call goes through `client.beta.messages.create` and lists the beta in `betas`.

```python
import anthropic

client = anthropic.Anthropic()

response = client.beta.messages.create(
    model="claude-sonnet-5",
    max_tokens=16000,
    betas=["advisor-tool-2026-03-01"],
    tools=[
        {
            "type": "advisor_20260301",
            "name": "advisor",
            "model": "claude-opus-5-6",
        }
    ],
    messages=[
        {
            "role": "user",
            "content": "Build a concurrent worker pool in Go with graceful shutdown.",
        }
    ],
)

print(response)
```

Here `claude-sonnet-5` is the executor and `claude-opus-5-6` is the advisor. The advice arrives in an `advisor_tool_result` block in `content`; from `claude-opus-5-6` it is encrypted, readable by the executor only.